Some problems cannot be mapped out in advance: the number of steps is unknown, and obstacles only become visible once work is under way. For these open-ended tasks, which lack a clear route at the outset, a lone agent that plans, acts with its tools, observes the results and adjusts its approach is a strong choice. That design is the single-agent system, and this "when to use" advice comes from the common architecture patterns chapter of Anthropic's guide "Building Effective AI Agents."